**Both ends of my requests are out of control: giant pasted inputs and rambling replies. Is `max_tokens` the answer?**

Only as a backstop, and only for output. The Claude API has a separate cost lever for each end.

On the way in, use token counting as an ingestion gate: count unbounded user-supplied input before it enters the request, so that your application decides what gets through.

On the way out, combine three measures. Specify the output shape by showing an example of the response that you want, which is the main way to shorten long visible replies. Keep `max_tokens` behind that as the backstop. Add a stop-sequence sentinel, a marker that ends the response, for cases where an early exit is enough. Input and output hygiene are both free wins that lower spend without lowering quality.